One private Model Context Protocol (MCP) server can have two audiences: colleagues chatting in claude.ai, and an application built on the Messages API or Claude Managed Agents. Serving both means setting up two tunnels. The colleagues are covered by the MCP tunnel in Claude Enterprise, which surfaces the server as a custom connector. The application can't reuse that tunnel, so the team also needs a separate MCP tunnel on Claude Platform.